**My file reader blew up because Claude's text editor tool sent a folder path with `view`. Is that a bug?**

It's valid behavior. The `view` command covers directories as well as files, so a request like this one is legitimate:

```json
{
  "type": "tool_use",
  "id": "toolu_02B19r91rw91mr917835mr9",
  "name": "str_replace_based_edit_tool",
  "input": {
    "command": "view",
    "path": "src/"
  }
}
```

Your handler should extract `path` from the `tool_use` content block, which is Claude's request to run the tool, and then branch on what the path points to. For a directory such as `src/`, list what it contains. For a file such as `primes.py`, read its contents. Either way, your application returns the outcome to Claude afterward.